**Ever since I turned on the Bash sandbox in Claude Code, I keep having to redo `ant auth login`. What's going on?**

The `ant` CLI's OAuth tokens are short-lived and get renewed. When Claude Code's Bash sandbox is on, an `ant` call running inside it can't save the renewed token, and you may then be forced to sign in again.

Look at the `expires` time that `ant auth status` displays. After that time has passed, type this in Claude Code before any sandboxed `ant` call runs:

```
! ant models list
```

The leading `!` executes the command outside the sandbox, so the restriction on saving the renewed token doesn't apply to it.